# Newcomer's Guide to Reading an MCP Group Charter

If you want to join a Model Context Protocol Working Group (WG) or Interest Group (IG), its charter is a good first read. SEP-2149, a Final process proposal created 2025-01-15, gives all charters one template, partly so that community members can understand any group's operations without learning a new format. The same standardization makes every group answer the critical governance questions, lowers the overhead of starting a group, and creates accountability by putting things in writing. The SEP is preserved as accepted and does not show later changes.

**Find the meetings.** Operations describes how the group currently meets. The SEP illustrates it with this table, which is an example and not a required schedule:

| Meeting | Frequency | Duration | Purpose |
| - | - | - | - |
| Working Session | Weekly/Biweekly | 60 min | Technical discussion, proposal review |
| Office Hours | Monthly | 30 min | Open Q&A for newcomers and observers |

In a group that follows this pattern, Office Hours is the meeting aimed at you.

**Pick a level of involvement.** As an Observer you can learn without committing to anything. As a Participant you can contribute while not carrying a WG Member's full responsibilities. WG Members, a tier found primarily in WGs, are accountable for the work and hold decision rights. Leads and Facilitators keep operations continuous.

**See how the charter has changed.** Scroll to the end, where the Changelog lists charter versions along with their dates and the changes made.